**Archive a Vault on Google Cloud (Anthropic managed)**

On Google Cloud (Anthropic managed), the Claude API's beta Archive a Vault endpoint is reached through `claude.googleapis.com`. The URL contains the project, the `global` location and the workspace ID before `/invoke/v1/vaults/$VAULT_ID/archive`. A vault stores credentials for use by agents during sessions. The bearer token comes from `gcloud`.

```bash
curl https://claude.googleapis.com/v1/projects/$ANTHROPIC_GOOGLE_CLOUD_PROJECT/locations/global/workspaces/$ANTHROPIC_GOOGLE_CLOUD_WORKSPACE_ID/invoke/v1/vaults/$VAULT_ID/archive \
    -X POST \
    -H 'Content-Length: 0' \
    -H 'anthropic-version: 2026-10-21' \
    -H 'anthropic-beta: managed-agents-2026-04-01' \
    -H "Authorization: Bearer $(gcloud auth application-default print-access-token)"
```